**I'm putting together my first request to list Managed Agents sessions through Amazon Bedrock. Which Anthropic-specific headers go on it, and what values do I put in them?**

The Claude API reference's curl example for List Sessions (Amazon Bedrock) sends two Anthropic headers, one for the version and one for the beta:

```bash
-H 'anthropic-version: 2026-10-21' \
-H 'anthropic-beta: managed-agents-2026-04-01'
```

`anthropic-version` carries the value `2026-10-21`. `anthropic-beta` carries `managed-agents-2026-04-01`, the beta identifier for Managed Agents. The two dates differ, so copy each one exactly and don't reuse one for both. The endpoint, `GET /anthropic/v1/sessions`, lists both headers as optional: `anthropic-version` is a string and `anthropic-beta` is an array of beta values. Neither header authenticates you. The example handles that separately with AWS credentials and Signature Version 4 signing.